**Q: Claude Desktop on 3P, Bedrock backend. Do Code sessions need their own provider setup?**

No. `inferenceProvider` and the provider credential keys pick the inference backend and supply credentials for Code sessions too. Those credential keys are `inferenceGateway*`, `inferenceAnthropicApiKey`, `inferenceAnthropicAws*`, `inferenceAnthropicGoogleCloud*`, `inferenceVertex*`, `inferenceBedrock*`, `inferenceFoundry*` and `inferenceCredentialHelper*`. A Code session in Claude Desktop on 3P talks to the same provider and endpoint as tasks do. It also uses the same credentials, with two exceptions: when your organization's launcher starts the session, and when an SSH session uses an AWS or Google sign-in on the host. These keys are always applied, so user-level Claude Code settings and a separately deployed `managed-settings.json` can't override them.